**Why a file-fixing hook can loop forever in Claude Code**

An endless cycle begins when a hook's own write counts as a new change: the script rewrites the watched file, Claude Code sees it and starts the script again. With `perl -i`, the write happens even if no text matched. The way out is a check that is true only while the defect is present. To convert CRLF endings to LF, test for a trailing carriage return before stripping it:

```bash
if grep -q $'\r$' "$FILE"; then perl -pi -e 's/\r$//' "$FILE"; fi
```

This precaution applies to self-rewriting handlers of the `FileChanged` event.